Customers of a bike-rental chatbot say "thanks, bye" and the bot checks the inventory tool anyway. It started after the switch to Claude Opus 4.5. In the system prompt sits a line added long ago, when an older model kept skipping the tool:

```text
CRITICAL: You MUST use this tool when a customer mentions a bike.
```

Claude Opus 4.5 and Claude Opus 4.6 are more responsive to the system prompt than previous models. Wording designed to cure undertriggering (using tools or skills too rarely) might now cause overtriggering on these two models. The remedy is to soften the aggressive language into a normal instruction:

```text
Use this tool when a customer asks whether a bike is available.
```

Any similarly forceful lines about skills in the Claude API system prompt deserve the same edit.